**Getting element references to target in later browser actions**

A browser action that targets an element by reference needs that reference first. In the Claude Messages API's browser toolset, one way to obtain references is to request the page's structured accessibility tree, in which they appear in a form such as [ref_7]. The tree can cover the whole page or only the subtree below the element passed in `ref`. The tool that produces it is `read_page`, whose input is described by `BrowserReadPageInput`.

```
name: "read_page"
toolset_name: "browser"
input: BrowserReadPageInput
```